Agents on a furniture store's support team complain that when the chatbot gives up and passes a customer along, the ticket arrives empty. Their team lead asks a backend developer what should happen at the moment of transfer.

For Zoom Virtual Agent, the Zoom plugin, a partner-built Claude plugin in the anthropics/knowledge-work-plugins repository, covers this in the bot-to-agent escalation scenario of its virtual-agent skill. The recommendation has three parts. The integration listens for the `support_handoff` payload. It then persists that payload to a backend, where it can enrich the CRM record or the ticket. Finally, it routes the customer into the live support workflow. The middle step is the one that speaks to the agents' complaint: once the `support_handoff` payload is saved on the backend, the developer can use it to fill in the ticket.